**Can Claude tell me which nCino sandboxes I have, or look up known issues, if I use the nCino MCP?**

Yes to both. The nCino MCP, the connector that links Claude to an nCino environment, lets an administrator ask which sandbox orgs they can access. It also lets Claude search nCino help documentation and known issues, so a troubleshooting question can start in the chat rather than in a separate search. Beyond those, you can have Claude review release contents and package dependencies. All of this happens in conversation with Claude instead of by navigating the nCino console.